For relation extraction, the knowledge graph evaluation in Anthropic's claude-cookbooks repository gives a baseline recorded with `claude-haiku-4-5` and the guide's extraction prompt. It shows precision of 0.70–0.85, recall of 0.55–0.70 and F1 of 0.60–0.75. The README describes the ranges as indicative and explains that real scores vary run to run because the model is non-deterministic.